**NDA triage at scale with Claude Cowork**

Triage means sorting incoming work by how much attention it needs. Claude Academy's "NDA triage at scale" use case applies the idea to non-disclosure agreements: Claude Cowork screens each inbound NDA against the legal team's playbook, the document recording the positions that team has already taken. Standard NDAs are routed for signature, and only the exceptions reach counsel.

Anthropic's Commercial Legal plugin offers a starting point for this work. It is one of twelve practice-area plugins for legal teams, and it reviews vendor agreements, NDAs and SaaS subscriptions against either a sales-side or a purchasing-side playbook. The plugin also tracks renewals and cancel-by deadlines, sends escalations to the right approver, and turns reviews into summaries for business stakeholders. Its `/review` skill performs the playbook review and is already structured to sort an NDA green, yellow or red, which separates standard paper from the exceptions.

The triage request has three parts. Claude marks, for every criterion in the playbook, whether the NDA meets the team's standard. If everything passes, Claude marks the NDA cleared and routes it for signature. If anything is off-standard, Claude lists only the exceptions, each with a one-line reason.

Each part serves a purpose. Going criterion by criterion makes the playbook a fixed checklist, so all NDAs are screened the same way. Having only two outcomes gives Claude a binary decision, and that is what lets standard paper move without a lawyer touching it. The one-line limit keeps the exception list short enough to scan, so counsel opens the file already knowing which clause to read.